**Q: Redirect URI for browser-based gateway sign-in in Claude Desktop on 3P?**

When `inferenceGatewayOidcAuthFlow` is `browser`, which is its default and runs the identity provider sign-in in the system browser, register this redirect URI with your identity provider:

```
http://127.0.0.1:<port>/callback
```

For Microsoft Entra, register it without the port:

```
http://127.0.0.1/callback
```

Both forms use `http` and end in `/callback`. Be aware that `inferenceGatewayOidcAuthFlow` is deprecated in favor of `inferenceIdpAuthFlow` together with `inferenceIdpOidc`, to be adopted once every desktop in the fleet is on a release that reads them. The original key keeps working, with no end date set.